**Allow list and block list together in one request?** I'd like Claude to search a few trusted sites while also banning some others.

Pick one. A Claude API request may use `allowed_domains` or `blocked_domains`, but not both. Server tools that access the web, such as web search and web fetch, accept these parameters to control which domains Claude can reach. They are fields on the tool object itself:

```json
{
  "type": "web_search_20250305",
  "name": "web_search",
  "allowed_domains": ["example.com", "docs.python.org"]
}
```

Since you already know your trusted sites, `allowed_domains` fits your case. If you would rather name the sites to keep out, put them in `blocked_domains` on the tool and leave `allowed_domains` out of the request.